A consultant at an engineering firm built a handy add-on for Claude in her own personal collection, and the firm's administrator wants the actual files of one release so he can read through them.

The Claude API offers Download Plugin Version Archive for this:

```
GET /v1/organizations/plugins/{plugin_id}/versions/{version}/content
```

The call downloads that version's `.zip` archive exactly as stored, so the administrator reads the same archive that is held for the Plugin version. He fills in the Plugin's ID and the version in the path.

One detail applies because of where this Plugin lives. Downloads of Plugins from members' personal plugin marketplaces can be recorded on the Compliance API activity feed, and the consultant's Plugin is in her personal marketplace.